Right after clicking **Test setup** in the Claude Console, a developer of a construction firm's site-report tool sees denied role requests from Anthropic in AWS CloudTrail. He starts loosening his IAM roles to make the denials go away.

He should stop. With customer-owned storage on Amazon S3 (Enterprise Frontier Safeguards on Claude Platform, in beta), both **Test setup** and Anthropic's once-a-day bucket check send requests whose external ID or source identity is missing or wrong. The source identity is the value naming the kind of work. His roles must refuse those requests, so such refusals are expected.

One pattern does deserve attention: a refusal of a request that carries his external ID together with a source identity the role accepts. That isn't expected, and it might mean an AWS organization policy is blocking Anthropic.